**Amazon Bedrock: we already accepted the ZDR terms. Do we redo it for every AWS account?**

Acceptance and setup are separate matters. If you already accepted the version of the terms that Anthropic's Verification Portal shows, you don't need to accept them again. The version is the condition, so compare what you accepted with what the portal displays.

Setup, on the other hand, is per account. On Amazon Bedrock, you set up zero data retention (ZDR) for each AWS account that serves your end customers, the customers who use your Claude-based product. Some of that may be done already, because AWS might have turned on ZDR for some of your accounts. Ask your Anthropic account team which ones have it.